**Preserving a tunnel's existing CA when setup runs again**

A certificate authority (CA) already on a Claude Enterprise MCP tunnel is kept by setup, so the storage that may contain it shouldn't be deleted before a rerun. Where that storage lives depends on the deployment tool. Docker Compose installs use the `data/` directory. Helm and Argo CD installs use a Secret which, under the default install name, is called `mcp-tunnel`.